**I updated a memory and the response shows `content: null`. Did I just wipe my data?**

That `null` comes from the response view. The Claude API's beta Update a Memory endpoint defaults to `view=basic`, and in a basic view the memory object's `content` is `null`. Add `view=full` to the query string if you want the text included.

You can also check the memory without fetching its text. `content_size_bytes` and `content_sha256` are always set on the memory object, whichever view the response uses. Compare them with the values that you saw earlier to detect whether the content changed.